A kiosk at a science fair prints Claude's fun facts to a bare terminal screen. Between two facts, visitors see a line about something being deprecated, even though the client was built to stay quiet:

```typescript
const client = new Anthropic({ logLevel: "off" });
```

The developer then tries passing a custom `logger`, and the line keeps appearing.

Both attempts fail for the same reason. In the Anthropic TypeScript SDK, deprecation warnings can appear at any log level, `'off'` included. Warnings about a deprecated model or a deprecated `thinking` setting go through `console.warn`, even when a custom logger is set. The `'off'` level silences the SDK's ordinary log messages, not these warnings.

The useful step is to read the line, see whether it concerns the model or the `thinking` setting in the kiosk's request, and change that part of the request.